Amara, a freelance backend developer, runs Claude Code with an API key. She has added the browser extension so Claude can test her signup page, yet she can't get browser tasks going. A friend suggests swapping the key for a long-lived token from `claude setup-token`.

That swap won't help. Claude Code's Chrome integration, the link to the Claude in Chrome extension that lets Claude operate the browser, isn't supported when authenticating with an API key or with a long-lived token from `claude setup-token`. It requires a direct Anthropic plan, meaning Pro, Max, Ultra, Team, or Enterprise, and signing in to Claude Code with the `/login` command. Once Amara has one of those plans and has signed in with `/login`, she can start a browser-connected session by running `claude --chrome` in her shell.